**Semantic and non-semantic dates as versions (MCP Registry)**

Date-style version strings for Model Context Protocol (MCP) servers fall into two groups in the MCP Registry, which is in preview.

| Example | Type | Guidance |
| - | - | - |
| `2025.11.25` | semantic date | Recommended |
| `2025.6.18` | semantic date | Recommended, with caution |
| `2025.06.18` | non-semantic date | Allowed, with caution |
| `2025-06-18` | non-semantic date | Allowed |

Semantic dates are recommended, while non-semantic dates are only allowed. The caution applies to the two similar-looking strings `2025.6.18` and `2025.06.18`.